**Decision guide: choosing a resource in Claude Academy's "Collaborating with AI" collection**

Match the need to the resource.

**You have not met the AI Fluency framework before.** Open "AI Fluency: Framework and foundations". It is marked "Start here", and it uses the 4D framework (Delegation, Description, Discernment, and Diligence) to teach effective, efficient, ethical, and safe collaboration with AI.

**You want tactics to try in your daily work.** Use the tutorial "The 4 Ds of AI Fluency — Behavioral Indicators". This quick reference covers every AI fluency behavior cited in the Anthropic Education Report, shows what each one looks like, and pairs the behaviors with specific tactics.

**You need to tell readers how AI contributed to something you produced.** Go to "Writing an AI diligence statement". A diligence statement is a disclosure of AI use in your work, and this resource helps you make that disclosure transparent and specific.

**You want research findings on how people work with Claude.** The collection carries four Anthropic Education Reports:

- "The AI Fluency Index"
- "How people check Claude's work"
- "How university students use Claude"
- "How educators use Claude"

**Your question is how AI collaboration skills develop.** Of those four reports, read "Anthropic Education Report: The AI Fluency Index". The index that it presents tracks 11 observable behaviors over thousands of conversations on Claude.ai in order to understand how people build these skills.